**I'm new to this. I have a list of spend limits from the API, but how do I tell who or what each one is for?**

Look at the `scope` field. On every limit returned by the Claude API's beta List Spend Limits endpoint, `GET /v1/organizations/spend_limits`, `scope` describes what the limit applies to. It is a tagged union on `type`: the object takes one of several shapes, the `type` value tells you which shape you have, and each variant carries the identifier for its own scope. A limit on one user looks like this:

```json
{
  "type": "user",
  "user_id": "user_01WxYzAbCdEfGhJkMnPqRsTu"
}
```

Branch on `scope.type` first, then read the identifier that belongs to that variant, which here is `user_id`.